**Briefing: why the deposition-prep skill keeps outlines short**

Anthropic's deposition-prep skill, found in the litigation-legal plugin of the anthropics/claude-for-legal repository, classes a deposition outline as oral advocacy rather than written advocacy. The outline is read aloud in real time, and the skill draws several instructions for Claude from that.

*Fewer topics.* The skill advises choosing the 3-4 topics that actually matter instead of covering everything. Its illustration is a 200-question outline on a 4-hour deposition: the lawyer ends up skimming, and skimming is how a line of questioning gets lost mid-sequence. In oral work, it says, "too thorough" reads as unfocused. When length comes from a deep record, Claude is to state that and flag where the lawyer should collapse the outline.

*Strongest material early.* The strongest confrontation should lead. The witness is freshest when the deposition begins, and the first pages of the transcript are those a judge or jury is likeliest to see.

*Adverse witnesses.* Their tightest questions go in the tightest sequences, and the rest of the outline is scaffolding.

*Rebuttal closings.* For a rebuttal closing prepared after the deposition, the standard tightens further, because the tribunal remembers the first two minutes and the last two.

This calibration applies to an outline that the skill describes as a map, built from the documents and the case theory. The map has four stages: it covers background, locks in the good facts, confronts the witness with the bad ones, and boxes in on the theory.